**Q: What changed for researchers at Bristol Myers Squibb day to day once they had Claude? I'm new to pharma and trying to picture it.**

They could go to the data themselves. According to Anthropic's case study, researchers at Bristol Myers Squibb (BMS) using Claude could query, work with and analyze company data directly, instead of relying on dashboards built by internal teams. This served a company-wide goal: making decades of siloed data, meaning data held in disconnected systems, instantly accessible and actionable, no matter where it lives or which function owns it. BMS was embedding Claude into the work of bringing medicines from research to patients.